# Change request template: new CA for a Helm-deployed MCP tunnel

**System:** Claude Enterprise MCP tunnel, Helm install `mcp-tunnel`, no certificate supplied at deployment.
**Change:** replace the certificate authority (CA) that the setup component created. Setup retains a stored CA on later runs, so the plan deletes it in the cluster and then reruns setup.

## Approval gates

| Gate | Evidence |
| --- | --- |
| Not a research preview tunnel | The claude.ai page has a **Connect tokens** section and shows no **Beta** badge or **Beta token**. Otherwise, consult the research preview upgrade guidance first. |
| Room for a CA | **Certificates** lists fewer than two unrevoked CAs, counting expired ones. |
| Old fingerprint | Printed and recorded. |
| Setup token | Created by an Owner under **Setup tokens**. |

If the second gate shows two, apply the first match: continue a partway-done replacement using the recorded fingerprint without making room (provided setup didn't stop at the limit); remove one install when two clusters or first hosts each use a CA; otherwise revoke an unused certificate.

## Execution

Store the token, expecting `secret/tunnel-setup created`:

```bash
kubectl -n mcp-tunnel delete secret tunnel-setup --ignore-not-found
(
  printf 'Setup token: '; read -rs TOKEN; echo
  [ -n "$TOKEN" ] && printf %s "$TOKEN" |
    kubectl -n mcp-tunnel create secret generic tunnel-setup \
      --from-file=setup-token=/dev/stdin
)
```

Delete the stored CA (irreversible), then immediately upgrade at the recorded version and digest, editing nothing further:

```bash
helm upgrade mcp-tunnel \
  oci://us-docker.pkg.dev/anthropic-public-registry/charts/tunnel:<chart-version>@<chart-digest> \
  -n mcp-tunnel \
  -f values.yaml &&
  kubectl -n mcp-tunnel rollout status deployment/mcp-tunnel &&
  kubectl -n mcp-tunnel get pods -l app.kubernetes.io/component=gateway
```

Teams on Argo CD replace this upgrade with a manual sync.